Two scripts at a community theater write the first words of Claude's reply for it. The ticket-email script, on Claude Sonnet 4.5, now fails on every call, while the program-notes script, on Claude Opus 4.5, still runs. Both use an Anthropic-operated platform.

Model status explains the split. On Anthropic-operated platforms, Claude Sonnet 4.5 is retired, and all requests to a retired model fail, whatever they contain. Claude Opus 4.5 is deprecated on those platforms. Partner-operated platforms set their own retirement schedules.

Changing the model name alone won't repair either script. Both rely on a prefill, meaning an `assistant` message placed last in the Messages API's `messages` list, and the recommended replacements for both models don't accept one. Each migrated request needs to end with a `user` message, with the format described in the system prompt, or with structured outputs where the goal is JSON that follows a schema.